**`span.model_request_start`, `span.model_request_end` and the compaction event**

`span.model_request_start` is emitted in a Claude Managed Agents session when model inference has started, and `span.model_request_end` is emitted when it has completed. Together they bracket a model request in the event history. A third event, `agent.thread_context_compacted`, sits in the `agent.*` namespace and reports something different: the conversation context was compacted. All three are events that the client receives from the session rather than events it sends.